A property manager in Vienna looks after a dozen apartment buildings, and the heating in all of them is administered through InHeat Admin. She would like to type a question about a particular building into Claude and get an answer without clicking through screens, but she is wary of anything that could alter a setting by accident.

The plugin for this is InHeat Control, listed on the Claude marketplace at claude.com/marketplace/plugins/inheat-control. It lets her ask Claude about the buildings, apartments and controllers she manages in InHeat Admin. Her worry about accidental changes is met by the plugin being read-only. It is meant for InHeat customers in the European Union, which covers her company in Austria. To get it, she opens the listing and chooses "Add to Claude".